**A gap in Resumable Messages coverage: the first request**

Resumable Messages, offered in beta on Claude Platform, continues a turn by means of a resumption token. That token is delivered only at the end of a response. As a result, a turn's first request can't be resumed if its connection drops, because the client never received a token. The steps to follow in that situation are the error recovery steps for streaming messages.